**How to find the thread that ran and preview it, request by request**

In a multiagent session of Claude Managed Agents, each session thread has its own event stream, and a connection previews only the thread it reads. Previews come from event deltas (`event_start` and `event_delta`), which are in beta for all models on the Claude API, Amazon Bedrock, Claude Platform on AWS and Claude Models on Google Cloud (Anthropic managed).

1. Send the beta header `managed-agents-2026-04-01` with each request. Thread endpoints are beta-gated and don't exist for a request that carries no managed-agents beta header.

2. If your current stream shows buffered events but no previews, the turn may have run elsewhere and never touched your thread. List the threads to find which one ran:

```http
GET /v1/sessions/{session_id}/threads
```

3. Open that thread's stream and opt in. The brackets are percent-encoded here as `%5B%5D`. In a shell, quote the URL, because `[]` is a glob pattern.

```http
GET /v1/sessions/{session_id}/threads/{thread_id}/stream?event_deltas%5B%5D=agent.message
```

4. Interpret any error by its status:

| Status | Check |
| --- | --- |
| 404 on the stream URL | The path, the session and thread IDs, and whether a managed-agents beta header was sent at all |
| 400 naming `event_deltas` | The value, which must be `agent.message` or `agent.thinking` |

One path mistake deserves attention: `/events/stream` exists only at the session level, so `/threads/{thread_id}/events/stream` is not an endpoint.

5. Display deltas as provisional text, and replace them with the buffered `agent.message`, the authoritative record, when it arrives.